**Getting a Claude prompt ready for production**

An application headed for production needs Claude prompts that behave consistently no matter how varied the users' inputs are. Reaching that level of reliability justifies spending extra time and resources early, before the prompt meets real users. The practice that takes this early spending and returns it in dependable prompts is prompt evaluation, the automated testing and scoring of prompts.